Thomson Reuters was one of Anthropic's earliest enterprise customers. CTO Joel Hron said in July 2026 that a benchmark did not decide the matter. "The number one thing that spoke to us was Anthropic's approach to building enterprise AI," he said, citing transparency, safety and responsible AI development. Deep research in legal, which the two companies built together, was the partnership's first proof point.